**`ANTHROPIC_ENVIRONMENT_KEY` does not carry over to AWS or Google Cloud**

`ANTHROPIC_ENVIRONMENT_KEY` holds the `sk-ant-oat01-...` key generated in the Console for one Claude Managed Agents (beta) environment. A worker, the process that polls the work queue and runs tools in a `self_hosted` environment, normally authenticates with it. Claude Platform on AWS and Claude Models on Google Cloud (Anthropic managed) both support `config.type: "self_hosted"`, yet neither accepts this key. On AWS the worker signs in with AWS IAM (SigV4) or an API key generated in the AWS Console. On Google Cloud it presents Google Cloud credentials.